**New to scheduled deployments in Claude Managed Agents. I never create the session myself, so how do I get its ID and watch the agent work?**

Go through the deployment run. When a scheduled run begins, `deployment_run.started` delivers a `data.deployment_run_id`. The `deployment_run.succeeded` event for that run carries the same ID, so you can match the two. Then fetch the deployment run, read its `session_id`, and subscribe to that session's events to follow the work.

"Succeeded" has a narrow meaning here: the run created its session. It doesn't tell you that the agent's task is finished, which you learn from the session events. All of this applies to scheduled runs only, as manual runs emit no `deployment_run.*` webhooks.